**Seconds that the model did not spend**

A stopwatch wrapped around an entire eval case counts time that has nothing to do with Claude's response: failed attempts that the client repeated, sleeps during backoff, waiting locally for a semaphore slot, and processing after the reply arrived. A variant unlucky with transient errors then seems slow for reasons unrelated to the model. All of that time can go into a separate wall-clock total when someone needs it. Only the duration of the last, successful request goes into the model-latency column.